**The Wi-Fi died during a streamed Claude tool run, and `err instanceof Anthropic.APIError` came out false. Bug?**

That's expected. In the TypeScript tool runner (`client.beta.messages.toolRunner` with `stream: true`), a connection lost mid-stream is not an `Anthropic.APIError`. The same is true when the SDK cannot parse a tool input's JSON at all, which rejects the `for await` loop. Treat these two cases alike: build a new runner and send the turn again, giving up after a capped number of consecutive failures. Real API errors get rethrown.

```typescript
} catch (err) {
  if (err instanceof Anthropic.APIError || err instanceof TruncatedToolInput || attempt >= 2) {
    throw err;
  }
  runner = client.beta.messages.toolRunner({ ...runner.params });
}
```

In this snippet, `attempt` counts failures in a row, and `TruncatedToolInput` is your own error class for deliberate stops.